TellMe is the name that the Claude marketplace listing for the Embat plugin uses when it describes how access works. The listing makes two statements about it: TellMe is read-only, and it inherits the user's existing permissions. The stated consequence is that every reply is scoped to what that user can already see.